**Before adding Lumnia to Claude, I want to check: it ships two pieces, a connection to Lumnia's server and something for requests, right?**

That's right. The marketplace listing for the Lumnia plugin for Claude shows two included components. The first, named Lumnia, is a connector that connects to `mcp.lumnia.com`. The second is called `lumnia-requests`, and it is meant for times when a user wants outside legal help or asks about their Lumnia requests, also called RFPs.